**Decision guide: curl or a browser for state Medicaid policy sites**

The `STATES.md` checklist in the fraud-detection skill of anthropics/healthcare notes, state by state, whether Medicaid policy files could be fetched with the command-line tool curl or needed a browser. Four entries illustrate the choices.

*If only the index page has a gate, try the files directly.* Alabama Medicaid publishes its provider manual as quarterly per-chapter PDFs, and the checklist records the April 2026 edition. The `.aspx` index has a CPT/CDT click-through, yet curl returns 200 on the chapter PDFs themselves.

*If the documents live on two hosts, choose per host.* Vermont's DVHA index lists about 25 supplement PDFs. Those on vtmedicaid.com can be fetched with curl. Those on dvha.vermont.gov need a browser, because Incapsula returns 403. Neither route yields a standalone Physician or Lab manual, since Vermont has none, and its HCBS (home- and community-based services) waivers fall under DAIL.

*If the whole site is gated, use a browser.* Kansas is marked browser-only. The KMAP portal holds 50 per-service fee-for-service (FFS) manuals behind a Kendo dropdown, and because the entire site is OAM-gated, curl receives a 302 redirect to `obrar.cgi`.

*If the host failed to resolve, expect cached identifiers.* The District of Columbia is also marked browser-only: dc-medicaid.com returned DNS SERVFAIL at crawl time, so the document IDs came from cache. DHCF policy there consists of about 15 per-type MMIS billing manuals plus DCMR Title 29 rulemakings on dhcf.dc.gov. Non-emergency medical transportation is brokered (MTM), and no standalone Lab manual exists.